Agent Skills on the Claude API reach a request from one of two origins: Anthropic pre-builds some, and developers upload custom ones. A Skill of either kind is a folder of instructions, scripts, and resources, requires code execution, runs in the same execution environment, and is described with the same `container` structure. Only origin and management differ. These two Python entries have matching keys:

```python
{"type": "anthropic", "skill_id": "docx", "version": "latest"}
{"type": "custom", "skill_id": "skill_01AbCdEfGhIjKlMnOpQrStUv", "version": "latest"}
```